The official Zoom changelog, at https://developers.zoom.us/changelog/, is the first thing the Zoom plugin's SDK Upgrade Guide says to check before any Meeting SDK or Video SDK upgrade. The guide, a file in the partner-built Zoom plugin in Anthropic's knowledge-work-plugins repository, marks this step as important and says to do it always. According to the guide, the changelog lists four kinds of information: the latest SDK versions with their release dates, breaking changes and deprecations, new features and improvements, and bug fixes and security patches.